Amazon Bedrock usage of Claude Code is a known limitation of the Claude Enterprise Analytics API. When an organization's developers run Claude Code through Bedrock, the API returns no Claude Code activity for that usage. The limitation is tied to the Bedrock usage itself, so a Claude Code adoption report built from this API is incomplete for an organization that routes some or all of its Claude Code work that way.